An old warehouse system at a wine importer can fire plain web requests and nothing else. Its maintainer wants it to fetch the company's list of Claude add-ons, and later to change some of their settings.

The Plugins API, available to Claude Enterprise organizations, can be called without an SDK as long as the request carries the right headers. Every raw call sends `x-api-key`, holding an Enterprise Admin API key, and `anthropic-version: 2026-10-21`:

```http
GET /v1/organizations/plugins
x-api-key: <Enterprise Admin API key>
anthropic-version: 2026-10-21
```

When the maintainer adds a call that has a JSON body, that request needs one more header:

```http
content-type: application/json
```

A colleague's SDK script shows no version header in its code, which might suggest that it is optional. The SDKs and the `ant` CLI send `anthropic-version` on the caller's behalf, whereas a raw request has to include it.